The `masking` option of the `ZoomCobrowse` constructor masks content by CSS selector in the Zoom Cobrowse SDK, hiding sensitive information from agents. It holds a `selectors` array. The example in the partner-built Zoom plugin's features reference lists three kinds of selector: a class selector (`.sensitive-data`), an ID selector (`#credit-card-field`) and an attribute selector (`[data-private]`).

```javascript
const cobrowse = new ZoomCobrowse({
  sdkKey: SDK_KEY,
  token: token,
  masking: {
    selectors: [
      '.sensitive-data',
      '#credit-card-field',
      '[data-private]'
    ]
  }
});
```